Pressing Enter by itself cancels an Entra ID device-code sign-in in Claude Code, and Claude Code stores nothing until the developer confirms. Before confirming, the developer checks that the displayed account is their own. If no account appears, they confirm only when they typed the code on Microsoft's page themselves; in every other case they cancel. With `claude auth login --organization-gateway`, confirming means `y` followed by Enter. Inside Claude Code, it means selecting **Yes, continue** rather than the preselected **No, cancel**.